**I've been recruiting for fifteen years and lately every resume reads like it was polished by the same hand. Is that the problem Skillfully set out to solve, or was it something else?**

That is the problem. In Anthropic's case study on Skillfully, CEO Brett Waikart said: "Employers are frustrated by resume-driven hiring because applicants can use AI to rewrite their resumes en masse." The case study adds that candidates can generate and submit hundreds of tailored applications with a click, which makes genuine talent hard to spot. Skillfully chose not to repair the credential-based system. It built interactive simulations, powered by Claude, in realistic workplace scenarios, moving the employer's attention from what people claim they can do to the skills they can actually bring to the job.